**Our UI ships in six languages. Could I build a lookup table that maps each of Claude's thinking titles to a translated string?**

A lookup table amounts to parsing titles, which you shouldn't do. Thinking titles are the beta status lines that the Claude Messages API streams when `thinking.display` is `"titles"` and the `thinking-display-titles-2026-12-01` beta is sent. Their wording can change, their number can change, and so can the language they're written in, so there is no fixed set of strings to match.

You also can't count on getting one: a thinking block may hold several titles or none. Show an indicator of your own, which you can translate freely, until a title arrives.